# Worked example: getting a Claude Code worktree running in a Git LFS repository

A developer has a game repository whose art files are stored with Git LFS. She wants a second Claude Code session in its own worktree, a separate working directory with its own branch.

```bash
claude --worktree fix-textures
```

**First attempt.** Creation fails with `The repository git config has a conditional include (includeIf)`. She has an `includeIf` in both the repository's `.git/config` and her global config. Only the repository's matters, because a global `includeIf` doesn't trigger this error. She moves the included settings directly into `.git/config`, removes the `includeIf` there, and retries.

**Second attempt.** A new error appears: `The repository git config defines a filter driver whose name cannot be neutralized (contains "=" or a newline)`. A filter driver is a shell command defined in git config, and one of hers has `=` in its name. Renaming or removing it in `.git/config` both work; she no longer uses it, so she removes it.

**Third attempt.** The worktree is created, but the art files are LFS pointer files. She had set up LFS with `git lfs install --local`, which writes the LFS filter into the repository's own `.git/config`. Inside the worktree she runs:

```bash
git lfs pull
```

The real files arrive. A colleague who had run plain `git lfs install`, which writes to the global git config, isn't affected by the pointer-file behavior.